**Delivering `inferenceFoundryBaseUrl`**

`inferenceFoundryBaseUrl`, the gateway base URL for Claude Desktop on 3P with Microsoft Foundry, can be set in an MDM profile, in the local configuration file, or from a bootstrap server. From a bootstrap server it is one of the keys that require user consent: the value applies only after the user approves it, unless machine-scoped device management set that server's address. The `trustBootstrapDelivery` key overrides that default. MDM and local file values need no approval.